**Anthropic's computer use reference implementation**

Anthropic's reference implementation for computer use is ready-made infrastructure that handles the complex parts of turning Claude's requests for clicks, keystrokes and screenshots into real actions. It is found in the Anthropic quickstarts repository on GitHub, which also holds the full setup guide. Because it exists, developers do not have to build this infrastructure from scratch.